A lengthy coding session in Claude Code or an agentic task in Claude Cowork draws on a Claude Enterprise organization's usage much more heavily than an ordinary chat does. Within any surface, a longer prompt or a conversation that runs longer also adds to the total. What grows in each case is the token count, because Claude Enterprise measures usage in tokens. A user who wants to see their own figure can open Settings → Usage.